A dependency that never actually made it into the package is almost always behind a "works on my machine" failure in MCPB, the format that ships a local MCP server with its runtime. To catch such gaps, the bundle should be tried before release on a computer that lacks the developer's own toolchain. That pre-shipping check is recommended by the build-mcpb skill in the anthropics/claude-plugins-official GitHub repository.